A draft wiped out with Ctrl+C is recoverable in Claude Code from version 2.1.288. The text returns, together with anything pasted and any images, when the user presses Up while the prompt is empty. For moving around the agents view, that version lets a user jump from group to group with Alt+↑/↓ and search for a session by its name with Ctrl+F. Different keys for those two actions, or for rename, are assigned in keybindings.json.